**Q: Hobby project, first time giving Claude more than one tool through the Messages API. My handler grabs the first call it finds, runs it, and ignores the rest of the response. It's worked so far, but am I just getting lucky?**

Possibly, because that handler will miss calls. Once Claude has several tools, one response can contain more than one call. This is called parallel tool use, and it means that "one call per response" isn't a safe assumption.

Go through the whole response and collect every `tool_use` block, since each one is a separate call from Claude. Then format a `tool_result` block for each, with a `tool_use_id` that matches its call. If you later add async tools, which run in the background, some of the calls in such a response can be async too.